**Method and path for fetching an org invite on the Claude API?**

Use GET on `/v1/organizations/invites/{invite_id}`. That is the Get Invite endpoint, which retrieves one organization invite by its ID. On the `https://api.anthropic.com` host, the full request looks like this:

```bash
curl https://api.anthropic.com/v1/organizations/invites/$INVITE_ID \
    -H 'anthropic-version: 2026-10-21' \
    -H "Authorization: Bearer $ANTHROPIC_API_KEY"
```

The last segment of the path, written `{invite_id}` in the template, is replaced with the ID of the invite you want. In the command above, the shell variable `INVITE_ID` fills that segment. Both `organizations` and `invites` are plural in the path.